Thirty days or more is the lead time for loading a planned new checkpoint signing key into your own verifier for the beta Access Transparency log. For a replacement key, use that time to record its fingerprint and the switch date, when it takes over, and finish before the switch. In a planned rotation, the `log_keys` array of the Compliance API's keys endpoint shows the key over the same period. The announcement itself appears in Anthropic's published key fingerprints table.